A reliability engineer at a bottling plant sorts his spreadsheet of machine stoppages by lost time and hands it to his manager. A colleague sorts the same data by how often each machine fails and gets a different order. They cannot agree on which list is right.

The bad actor mode of the breakdown-diagnosis skill in the Claude for Manufacturing plugin says both are needed. A bad actor is the asset causing the most downtime, and the mode tells Claude always to rank assets two ways: by total downtime minutes, and by failure frequency. The plugin's `daily-production-report` skill ranks its downtime log the same way and for the same reason. The two rankings identify different problems, and those problems have different fixes, so choosing only one order leaves part of the picture out.